**Worked Example: A Blank Video Tile in a Zoom Video SDK Web App**

Suppose a developer's web app joins a Zoom Video SDK session without errors, yet the tile meant for another participant stays black. The developer turns to the quick diagnostic checklist in the Video SDK web troubleshooting guide of the partner-built Zoom plugin for Claude (anthropics/knowledge-work-plugins) and takes its six points in order.

Lifecycle comes first, and the code does run `createClient() → init() → join() → getMediaStream()`. Stream timing is also correct, with `getMediaStream()` placed after the completed `join()`. The third point, a listener for `peer-video-state-change`, fails because the app has none. So does the fourth, as the app still calls the deprecated `renderVideo()` instead of `attachVideo()`. The remaining two points pass: the user granted camera and microphone access, and the browser is a supported one.

Those two failures are among the three causes that the guide lists for a video element showing black or nothing. The third is leaving the returned element unappended to the DOM, the page's element tree. One event handler addresses all three:

```javascript
client.on('peer-video-state-change', async (payload) => {
  if (payload.action === 'Start') {
    const element = await stream.attachVideo(payload.userId, VideoQuality.Video_360P);
    container.appendChild(element);
  } else {
    await stream.detachVideo(payload.userId);
  }
});
```

The handler branches on `payload.action`. For `'Start'`, it attaches the video of `payload.userId` at `VideoQuality.Video_360P` and appends the element to the container. In every other case, it calls `stream.detachVideo()` for the same user.